**Is there anything in the Claude marketplace for predicting drug properties of molecules?**

Yes. Inductive Bio is a plugin in the Claude marketplace, listed at claude.com/marketplace/plugins/inductive-bio. Its listing describes it as offering "state-of-the-art ADMET prediction models for drug discovery." ADMET is short for absorption, distribution, metabolism, excretion, and toxicity, and models of this kind estimate properties that decide whether a compound can work as a drug. The "state-of-the-art" wording is the listing's own description of Inductive Bio's models. The listing page includes an "Add to Claude" link for adding the plugin.